Graph Maker, the graphing plugin made by Pagespool, shows "Verified" as its developer tier in the Claude marketplace on claude.com. The marketplace explains the label in these words: "Verified plugins come from developers whose identity Anthropic has verified." The tier therefore describes the developer behind Graph Maker and says that Anthropic has verified who that developer is.